A strict switch statement that throws on unexpected input is the wrong way to process effective spend limit rows for Claude Enterprise members. The Spend Limits API treats scope types as an open set, so parsing code needs a default branch that carries on. The known levels are a per-user override (`user`), the seat tier (`seat_tier`), the group (`rbac_group`) and the organization (`organization`). The row reports which of these its limit resolved from in the field named `source`.